`skipped` is one of the three outputs of `bump-plugin-shas`, the GitHub composite action in `anthropics/claude-plugins-community` that refreshes pinned SHAs for external marketplace plugins. It holds a JSON array whose elements look like this:

```
{name, reason}
```

Each object gives the name of a plugin that the run passed over and the reason. For example, an entry flagged `releases-only` whose upstream has no published GitHub release (HTTP 404) keeps its pin and is recorded in `skipped`.